`anthropic-beta: platform-efs-attestation-2026-11-05` is the beta header that the documented request to the Claude API's List Eligibility Lists endpoint sends, since `GET /v1/user_profiles/eligibility_lists` is in beta. The same request sets `anthropic-version: 2026-10-21`. An `anthropic-workspace-id` header is accepted as well and is optional. Headers alone don't grant access, because only platforms that Anthropic has approved can call the endpoint.

```bash
-H 'anthropic-version: 2026-10-21' \
-H 'anthropic-beta: platform-efs-attestation-2026-11-05'
```